A platform that needs to know Anthropic's enforcement status for one of its registered end customers will see one of four strings on that customer's user profile: `unrestricted`, `pending`, `restricted` or `banned`. Because further values may appear later, any unfamiliar status should be handled as though it were `restricted`. In the beta User Profiles API of the Claude API, the type that carries these values is named `BetaUserProfileEnforcementStatus`.